**No traffic from the add-in until someone clicks**

A developer has added her research server to Claude for Outlook, deployed through Amazon Bedrock, and each user should reach it under their own login. She watches the server logs, opens Outlook, and sees no requests at all.

That silence is expected. Her entry in `mcp_servers`, the connector list of the Claude Office add-ins on third-party platforms, turns on OAuth sign-in:

```json
{ "url": "https://mcp.example.com/mcp", "label": "Research", "discover": true }
```

With `discover: true`, the MCP server shows up in the "Connectors" menu beside a "Connect" button, and the add-in sends it nothing until the user selects that button. After the user signs in, every request carries `Authorization: Bearer` with that user's token, plus any `headers` set in the entry. For as long as the add-in holds the token, it connects each time it loads.